**Q: We're taking smart reports access away from a department head on our Claude Enterprise plan. She assumes she can still open the reports she created, since they're hers. Is she right?**

No. Opening smart reports as a delegate depends on holding the **Smart Reports delegated admin** permission. Once she no longer holds it, she can't open smart reports, and that includes the ones she ran herself. Reports she already downloaded aren't affected, so any copies she saved remain usable. Changing her scope works differently: if you only edit which groups, departments, or cost centers she can report on, the reports she already ran stay available to her.